An admin who wants a new Claude Enterprise member placed in the right groups the moment they accept an invitation can name those groups in the invite itself. Group membership may confer whatever permissions the group's roles carry, so the Admin API demands the `write:rbac_groups` scope whenever any group is listed. The groups go, as `rbac_group_`-prefixed IDs, in the optional `rbac_group_ids` field of `POST /v1/organizations/invites`.